**Q: Checking my understanding of the Intralinks DealCentre AI connector: when someone's access to a document is revoked mid-deal, the tools Claude calls reflect that right away, with no cached permissions lagging behind?**

Yes, that matches what the Intralinks DealCentre AI listing on the Claude marketplace claims. It states that the connector, an MCP (Model Context Protocol) server, has "no separate copy or cache of permissions" from which it could serve stale data. When access to a document is changed or revoked, the listing says, the change is reflected immediately in what the tools can return. This covers changes to access as well as outright revocation, and it sits alongside the listing's statement that every tool call is scoped to documents the authenticated user is already permissioned to see.